Attribute definitions, acceptable values, AI generation instructions and attribute classes can all be inspected and edited from Claude when the Merchkit plugin is connected. Merchkit's listing groups these tasks under "Manage your taxonomy & schema." For teams in which several people work on the catalog, the plugin also makes it possible to track and audit catalog changes across team members.